Replacing a previous Claude version with one of the latest models is a task that Anthropic documents directly. A team that built on the Claude API with an earlier model and now wants Claude Opus 5.6, Claude Sonnet 5.6, Claude Haiku 5.5, Claude Fable 5.2 or Claude Mythos 5.2 can follow instructions written for that move. These instructions are the migration guides in the Claude Platform documentation. For news about changes to the API itself, the Claude Platform release notes are the resource to review alongside them.